A preview comes first whenever a change is made to the Google Ads account, and any newly created campaign begins paused. Those two behaviors are what the Claude marketplace listing states for the plugin named "OG for Google Ads: Manage, Audit & Report", which lets a user manage their live Google Ads account in plain words.